The ai-governance-legal plugin, part of Anthropic's claude-for-legal GitHub repository, maintains four things: a practice profile (governance tiers, red lines, policy commitments), a use-case registry, impact assessments and vendor AI reviews. All of them live in this directory:

```
~/.claude/plugins/config/claude-for-legal/ai-governance-legal/
```

According to the orientation in its `cold-start-interview` skill, the plugin learns the user's practice, risk calibration and house conventions and writes them into a plain-text file that it reads every time. Answers can be changed later.